A stdio server is a kind of MCP (Model Context Protocol) server that Claude Code runs as a local process on your own machine. This sets it apart from HTTP, SSE and WebSocket servers, which are remote. Stdio servers are ideal for tools that need direct system access and for custom scripts. Setup instructions that give a launch command such as `npx -y <MCP_SERVER_PACKAGE>` describe a server of this kind.